A response that was requested as schema-shaped JSON can still finish sooner than expected. Claude might refuse, or the output might run into the token limit. Code that goes straight to parsing would miss both cases. For that reason, an application using structured outputs on the Claude API (`output_config.format`) reads the response's stop reason and parses the JSON only afterward.